Half a page of nested hashes sits in a bike rental shop's Ruby code, describing the JSON that its developer wants back from Claude for each reservation message. Whenever a field changes, the hashes and the matching Ruby class both need editing.

The Claude Ruby SDK removes the handwritten schema. For structured outputs, which make Claude's reply follow a schema, a class that extends `Anthropic::BaseModel` is enough:

```ruby
class Reservation < Anthropic::BaseModel
  required :customer, String
  required :bike_type, String
  required :needs_helmet, Anthropic::Boolean
end
```

Passing `output_config: { format: Reservation }` to `client.messages.create` makes the SDK derive a JSON schema from the class and transform it. The parsed result is assigned to the response's `parsed_output` attribute as a typed Ruby object. True-or-false fields such as `needs_helmet` are declared with the type `Anthropic::Boolean`. The class is now the only place where the fields are described.